# Design note: supplying your own search tool to the Claude for M365 add-ins

**Goal.** An organization runs a search server inside its network and wants Claude for Excel, PowerPoint, Word, and Outlook, deployed through its LLM gateway, to search with that server.

**Design.** Two configuration keys work as a pair.

- `disabled_features` lists the slug `web_search`. This removes the add-in's built-in web search and web fetch tools, along with the web search toggle in the user interface. Queries from those built-in tools are served by Anthropic's search provider. Code execution does not change.
- `mcp_servers` attaches the internal server's search tool. Once the built-in search is gone, the model uses the tool the organization provides, and search queries stay on infrastructure the organization controls.

**Delivering the configuration.** The recommended approach is a bootstrap endpoint (`bootstrap_url`) or Entra ID sign-in with `gateway_auth_source=entra`, because neither puts a credential in the manifest or in a URL. If the team configures through the manifest URL anyway, `mcp_servers` is one of the keys that must follow `#` and never `?`. The add-in ignores it in the query string from October 19, 2026.

**Known limit.** A connector's approval card carries an "Always allow" button, such as "Always allow FactSet tools". Admins cannot remove that button with a `disabled_features` slug or any other configuration key. The available control is whether users get the connector at all. Leaving a server out of `mcp_servers` keeps its connector from users. An organization that manages the add-in from the Enterprise Admin Console withholds the server in the console instead. For that reason, the team should review each server before adding it to the list.